An artifact holding a company digest, meaning the interactive HTML publication that Claude creates, can be distributed in three ways. The user can share the artifact link, convert the digest to PDF for printing, or ask Claude to post a condensed version to Slack. With the link option, the people invited need a Claude account.